A civic-tech volunteer built a viewer for town council records: PDF agendas, plain text minutes and speaker-by-speaker transcripts. Clicking a reference opens one page too many in the PDFs and one speaker turn too many in the transcripts.

Citations in the Claude API locate passages differently for each document type:

- Plain text documents use character indices, counted from 0.
- PDFs use page numbers, counted from 1.
- Custom content documents, whose blocks the developer supplies, use content block indices counted from 0 in the document's `content` list.

In all three, the end value is exclusive, meaning it points just past the cited range. A page range starting at 3 and ending at 4 covers page 3 alone. A block range from 0 to 2 covers the first two blocks. The viewer should stop one short of each end value.